`anthropic.BetaManagedAgentsEventParamsUnion` is the Anthropic Go SDK type for one event sent to a Claude Managed Agents (beta) session. It is a union, meaning that the field you set determines the kind of event. Setting `OfUserMessage` makes it a user message. The event travels through `client.Beta.Sessions.Events.Send`, and the session ID identifies its destination.

```go
event := anthropic.BetaManagedAgentsEventParamsUnion{
    OfUserMessage: &anthropic.BetaManagedAgentsUserMessageEventParams{
        Content: []anthropic.BetaManagedAgentsUserMessageEventParamsContentUnion{{
            OfText: &anthropic.BetaManagedAgentsTextBlockParam{Text: "Explain the build script"},
        }},
    },
}
_, err = client.Beta.Sessions.Events.Send(ctx, session.ID, anthropic.BetaSessionEventSendParams{
    Events: []anthropic.BetaManagedAgentsEventParamsUnion{event},
})
```